A valid token that lacks the scopes needed for a FHIR request should produce `403 Forbidden`, not an authentication failure. The other code, `401 Unauthorized`, applies when the problem is the token itself: it is absent, has expired, has been revoked or is malformed (RFC 6750). Anthropic's fhir-developer-skill, published in the anthropics/healthcare GitHub repository as part of Claude for Healthcare, draws this line in its table of HTTP status codes.